**Declaring a database and a read-only SQL tool for DBHub**

Two things need declaring before a Claude Agent SDK agent queries Postgres read-only through the DBHub MCP (Model Context Protocol) server: which database to reach, and which tool may run against it. The database goes in a `[[sources]]` block with `id = "production"` and `dsn = "${DATABASE_URL}"`. The tool goes in a `[[tools]]` block that refers to that id:

```toml
[[sources]]
id = "production"
dsn = "${DATABASE_URL}"

[[tools]]
name = "execute_sql"
source = "production"
readonly = true
```

Both blocks belong in one file beside the script, named `dbhub.toml`. Without the `readonly` line, the tool would also run writes.